**Q: We already have internal tooling that fetches a Microsoft Foundry credential. Can Claude Desktop reuse it, or do we have to hard-code a key?**

Claude Desktop on 3P (third-party) with Microsoft Foundry can reuse it through a credential helper, set with the `inferenceCredentialHelper` configuration key. A credential helper is an executable that prints the credential to stdout at runtime, and the option exists for organizations whose tooling already obtains a Microsoft Foundry credential.

Per-user identity is not guaranteed with this approach: it depends on what the helper obtains. By comparison, the API-key approach (`inferenceFoundryApiKey`) always uses a shared key with no per-user identity, and in-app Entra ID sign-in identifies each user.